Priya runs compliance for a payments company. She has just compared a new final rule against her company's written policies, and she worries that the shortfalls she found will sit in a memo until everyone forgets them.

She ran that comparison with `/regulatory-legal:policy-diff`, a skill in the regulatory-legal plugin of Anthropic's claude-for-legal GitHub repository. The skill rates each requirement's gap as None, Partial or Full. Partial means the policy addresses one part of the requirement but not another. Full means the policy contradicts the requirement or doesn't address it.

The findings do not stop at the memo. The skill hands its results to a second skill, gap-surfacer, where every Partial or Full gap becomes a tracked item with an owner and a deadline. If Priya's diff shows two Partial gaps and one Full gap, three tracked items result.